Among the advanced ways to improve Claude's summaries beyond standard prompt engineering is fine-tuning. The term refers to training Claude on a custom dataset that is specifically aligned with your legal summarization needs, so that the model adapts to your use case. Availability is restricted: at present, fine-tuning Claude is offered only through Amazon Bedrock. The AWS launch blog has additional details.